Diego is nineteen and starting an electrician apprenticeship. He still uses the phone account his mother set up for him years ago, linked to the rest of the household. The Claude mobile app tells him he doesn't meet the minimum age of 18, and he doesn't remember ever entering a birthdate.

His mother may have entered it. The age that the Claude mobile app's check relies on is managed through his Google account or Apple Account. When that account is part of a family group, such as Google Family Link or Apple Family Sharing, a parent or guardian may have set the age when the account was created. Diego may need to work with his mother to review or update the account information. Anthropic cannot do it for him, as it has no access to app store account information.